**Stopping long-running work inside a mod's hook**

Suppose a hook in a Claude Code mod begins a slow operation and the user then interrupts, so the event being handled is abandoned. The slow operation needs some way to learn that it should stop. Claude Code gives the hook an `AbortSignal` for this case, which aborts once the hook's event is abandoned. Any long-running operation started within the hook should receive that signal. It's exposed as a property of the hook's `next` argument, under the name `next.signal`.